# How to fill in SKILL.md frontmatter for an Agent Skill

Every Agent Skill, a set of instructions that Claude reads when it becomes relevant, has a `SKILL.md` file with YAML frontmatter. The frontmatter needs two fields, `name` and `description`. These two values are the Skill's metadata, and they are the only part of each Skill that is pre-loaded at startup. The `SKILL.md` file itself is read once the Skill is relevant, and further files are read only as needed.

**Step 1: write the `name`.** Check it against four rules:

- It is at most 64 characters long.
- It uses only lowercase letters, numbers, and hyphens.
- It contains no XML tags.
- It contains neither reserved word, `anthropic` or `claude`.

A value such as `processing-pdfs` passes all four checks. The value `claude-tools` fails because of the reserved word, and `Processing_PDFs` fails because of its capitals and underscore.

**Step 2: write the `description`.** It cannot be empty, it is limited to 1,024 characters, and it cannot include XML tags. In content, it should cover two things: what the Skill does and when to use it.

**Step 3: reread the description for both halves.** "Extracts text from PDF files" states only the function. Adding "Use when the user asks for the text of a PDF" supplies the occasion.

**Step 4: cut surplus wording.** Any Skill shares the context window with the metadata of other Skills, along with the system prompt, the conversation history, and the user's request. The 1,024-character figure is an upper limit on the field.